Swapping one model name for another looked like a five-minute change to the developer of a municipal library's catalogue assistant. Her teammate was less sure and asked what else might break in their Claude API requests. She searched for one long upgrade checklist covering every model and could not find it.

Claude Platform publishes a separate migration guide for each target model, meaning the model that the code is moving to. The Migration Guide page at `https://platform.claude.com/docs/en/about-claude/models/migration-guide.md` lists those per-model guides. The lookup therefore takes two steps. She first reads the Migration Guide page to see the list, then fetches the guide for the model that the catalogue assistant will run on next. She can read both through the Claude Platform docs MCP server, which is the recommended route from an agent session, and `curl` returns the `.md` URL above as Markdown.